# Glossary: Enterprise Frontier Safeguards Setup Terms on Claude Platform

The entries below define words that an administrator meets while finishing setup of Enterprise Frontier Safeguards (EFS) on Claude Platform. EFS is in beta.

**Approval.** Anthropic's decision that a company is eligible. It doesn't switch anything on. EFS stays off until the company has done two further things: accepted the terms and set up a workspace.

**Verification Portal.** Anthropic's site for applying to programs, where the setup prompts appear after approval.

**Internal use and customer use.** The two answers to the portal's question about how an organization is used. Each organization gets its own answer, which must describe its real use as the EFS setup guide defines the two categories. Products for people outside the company count as **Customer use**. Agree on the answers before opening setup, since a company can't take back **Customer use** on its own.

**Linked organization.** A Claude organization that is connected to the company in the portal. Linking is a precondition for using EFS, and the company can't remove a link itself, so the list belongs in the plan made before setup.

**New organization.** One that the company picks during setup in place of an existing one. The portal usually creates it at the moment the terms are accepted.

**Configure.** What the Claude Console's **Programs** page (platform.claude.com/settings/programs) shows when the company has access after accepting the terms.

**Cloud resources.** What a company that uses EFS adds next, once **Configure** appears. A company that uses only Enterprise Data Controls, which the same application covers on Claude Platform, doesn't need a storage bucket of its own.